A car rental company's reporting agent is halfway through a fleet report when it finds that "last quarter" could mean the calendar quarter or the fiscal one. Earlier versions either froze at such moments or asked about trivia like column order.

The `# Delivering work` system prompt block for Claude Fable 5.1 sets the threshold:

```text
Read ambiguity the way a careful colleague would: make routine judgment calls yourself, and check in only when different readings would lead to materially different work.
```

Column order is a routine call. For a question that surfaces partway, the block prescribes a sequence. The model first completes everything independent of the answer, such as the vehicle inventory tables. It then states the assumption it made. When proceeding on a wrong guess would be unsafe or would make the work useless, it asks instead, placing the question at the end of a turn that also delivers the finished portion.